To limit where an agent's commands can connect, first check where those commands run. If they run on worker hosts inside your infrastructure, your own network policy applies and maintaining the hosts' network limits is your task; Claude Managed Agents (beta) calls this a self-hosted sandbox. If they run in an Anthropic-managed sandbox, the control is the set of network rules you define on the environment, and that option is the cloud environment.